**Choosing the version and folder of a git plugin marketplace**

Two details of a git repository may need spelling out when it's configured as a plugin marketplace for Claude Desktop on 3P. One is the revision: a branch name, a tag, or a commit SHA given in full, all 40 characters, goes in the entry's `ref` field. The other is the location of the `.claude-plugin` folder. When it sits in a subdirectory instead of the repository root, that subdirectory goes in `path`.